**Q: If I give the ai-governance-legal interview a statute number or a deadline, it just records what I say, doesn't it? I'm the lawyer.**

Not quite. The cold-start-interview skill of the ai-governance-legal plugin (Anthropic's claude-for-legal repository) tells Claude to sanity-check user-stated legal facts, where they can be checked, before writing them into the configuration. That covers rule citations, statute numbers, case names, deadlines, thresholds, jurisdictions and registration numbers. When your statement conflicts with Claude's understanding or with something you pasted, the skill has it surface the conflict and ask you to confirm: "You said the threshold is X; my understanding is Y — can you confirm which goes in the profile? `[premise flagged — verify]`" The skill's reason is that a wrong fact written into CLAUDE.md, the plugin's practice profile, propagates into every future output.